**I set every disable key I could find, yet our Claude Desktop on third-party (3P) machines hit `api.anthropic.com` about every ten minutes. We manage them in the Enterprise Admin Console. Is something broken?**

Most likely nothing is broken, because that timing matches the configuration check. An app that receives its configuration from the Enterprise Admin Console still connects to Anthropic with all the connection-disabling keys set:

* It contacts `api.anthropic.com` at every launch and at each configuration check (every 10 minutes by default) to download its configuration.
* It contacts `claude.ai` when the user signs in, along with other sign-in hosts.
* In Claude Desktop 20.10192.0 or later, it requests the model catalog, which labels the model picker, from `downloads.claude.ai`.

The console has neither `modelCatalogEnabled` nor `modelCatalogUrl`, so you can't turn the catalog off there.